**Q: We had zero Video SDK usage in February. Won't the growth figure for March in the Zoom plugin's year-to-date example just divide by zero?**

It won't. The year-to-date usage example in the partner-built Zoom plugin's minutes-calculation guide (anthropics/knowledge-work-plugins) checks the previous month first and returns `'N/A'` when that month's usage is zero.

```javascript
growthRate: prev > 0 ? ((curr - prev) / prev * 100).toFixed(1) + '%' : 'N/A'
```

Here `prev` and `curr` are the participant-minutes (summed participant durations) of two consecutive months. When `prev` is above zero, month-over-month growth is `(curr - prev) / prev * 100`, formatted to one decimal with a percent sign. Going from 2,000 to 2,500 participant-minutes yields `'25.0%'`.